How does a Claude API request end up in the same OpenTelemetry trace as the application step that triggered it? Open a span for that step and make the Anthropic SDK call while the span is active. The result is three nested levels: your span contains the SDK span, and the SDK span contains the API span. In Python, the call goes in the body of a `tracer.start_as_current_span(...)` block, after a tracer provider has been registered.

```python
from anthropic import Anthropic
from opentelemetry import trace

tracer = trace.get_tracer("my-service")

with tracer.start_as_current_span("draft_reply"):
    message = Anthropic().messages.create(
        model="claude-opus-5-6",
        max_tokens=1024,
        messages=[{"role": "user", "content": "Draft a short reply"}],
    )
```